# How to narrow a `read_page` result that exceeds the output cap

In the browser toolset of the Claude Platform's beta Messages API, the `read_page` tool returns a page's structured accessibility tree. Its output is capped at 50,000 characters. When a read exceeds that cap, there are two ways to narrow it: a smaller `depth`, or a `ref`.

**Step 1: lower the depth.** The `depth` number limits how many levels of the tree are returned. A read that leaves it out uses the default of 15. Any smaller value down to the minimum of 1 is allowed. This input limits the tree to five levels:

```json
{ "depth": 5 }
```

No `ref` is given here, so the read still begins at the page root.

**Step 2: find the element that matters.** The tree carries element references in a form like [ref_7]. These serve as targets for later actions. A reference is scoped to the tab that produced it and becomes stale after navigation or a major re-render.

**Step 3: read only that subtree.** Passing a reference as `ref` makes `read_page` return the subtree rooted at that element and not the whole page:

```json
{ "ref": "ref_7" }
```

**Step 4: combine both if needed.** The 50,000-character cap applies to the tool's output whether the read starts at the root or at an element. A subtree read can carry its own depth limit:

```json
{ "ref": "ref_7", "depth": 3 }
```

All three inputs follow the type `BetaBrowserReadPageInput`. To return to reading from the page root, omit `ref`.